One page is enough for a developer who wants to look up how to structure a Claude prompt with XML and, later, how to chain prompts together. That same page covers writing with clarity, supplying examples, role prompting and thinking, because Anthropic documents all of its prompting techniques for Claude there. Its title is "Prompting best practices," and Anthropic calls it the living reference.